Claude Enterprise per-seat activation credits, a promotion that Anthropic announced on June 2, 2026, were triggered by a user's first message. An eligible user on a usage-based Claude Enterprise plan received $1,000 in usage credits when they sent their first Claude Code or Claude Cowork message. One condition concerned earlier use: the person must not have used either product on a Claude Enterprise plan before.